Raising the effort level, enabling fast mode or pinning inference geography for a Claude Managed Agents agent takes more than a model ID, and the extra settings are nested with that ID. The plain version is a string:

```json
{"name": "Reviewer", "model": "claude-opus-5-5"}
```

Adding fast mode, which works only on a model that offers it, turns the value into an object:

```json
{"name": "Reviewer", "model": {"id": "claude-opus-5-5", "speed": "fast"}}
```

`effort` and `inference_geo` go in that same `model` object. A per-session `model` override replaces the object in full, so the agent's `effort` is not carried over.